Membership records and class schedules at a climbing gym are already exposed as tools by an MCP server. The gym's PHP developer wants a Claude front-desk agent to use them. His plan is a translation layer that lists the server's tools, copies each schema into a tool definition and forwards the calls.

That layer doesn't need to be written. The Claude SDK tool runner (beta) is the helper that calls the API, executes tools and feeds results back until Claude stops calling tools. The SDKs that offer it can also turn an MCP server's tools into runner tools. This conversion is in the Python, TypeScript, Java, Go, Ruby, PHP and C# SDKs.

He lets the PHP SDK convert the gym server's tools, gives them to the runner, and drops the bridge code from the plan.